**Troubleshooting: a Compliance API integration shows no prompts or responses for Claude Platform**

**Symptom.** Your organization uses the Claude Platform, you connected a security tool through the Claude Compliance API, and you see events but no conversation text.

**Cause.** This is expected. For the Claude Platform, the Compliance API delivers activity feed events: admin and system events (member and workspace changes, API key creation, account settings) and resource events (file creation, downloads, skill changes). Prompts and model responses are not available for the Claude Platform.

**Check the integration's scope.** Some integrations are built around Claude Enterprise conversations. Dash Security is one: it reads conversational intent in Claude Enterprise conversations to tell genuine threats apart from false positives and benign activity, and it detects sensitive-data exposure, prompt injection, and risky behavior with real-time monitoring and policy enforcement.

**Integrations that name Claude Platform support.**

- Datadog's Claude Compliance brings Claude Platform audit logs into Datadog. Security teams get admin activity, authentication events, and API key lifecycle events for SIEM and compliance use cases.
- Cribl accepts audit activity from Claude Platform as well as Claude Enterprise, ingesting it into Cribl Stream over HTTPS. The user activities it pulls include authentication, chat interactions, file uploads, and administrative actions, which you can normalize, enrich, mask, and route with your other pipelines.
- C1.ai extends identity governance to both products, with dormant-account detection, usage-informed access reviews, and automated lifecycle workflows.

**Getting access.** Claude Platform customers contact their Anthropic sales team about the Compliance API.